Placing text at exact coordinates on a form that has no defined fields was once a weak point for one of Anthropic's Agent Skills. Evals pinpointed where the failure lay, Anthropic said in its March 2026 skill-creator announcement, and the fix it shipped uses extracted text coordinates as the anchor for positioning. The trouble involved non-fillable forms, and the skill in question was the PDF skill.